**Disclosure overlays in the marketing-claims-review skill**

Anthropic's claude-for-legal repository on GitHub includes a product-legal plugin, and one of that plugin's skills, marketing-claims-review, checks marketing copy for claims that need substantiation, reframing or cutting. Beyond classifying individual claims, the skill watches for what it calls "disclosure overlays". An overlay is a fact pattern that places the copy inside an additional disclosure regime, on top of the ordinary question of whether a claim is supported.

Four overlays are named: testimonials or reviews, influencer content, "results may vary" or atypical results, and free trial, auto-renewal or negative option offers.

The skill does not supply a fixed rule for any of them. It instructs Claude to research the disclosure requirements that are currently operative in the applicable jurisdictions, including any platform policies and sector-specific rules. Claude is also told to verify that what it finds is current. The stated reason is that "these regimes are updated frequently."

Two of the overlays concern copy that comes from someone speaking about the product. For testimonials and reviews, the skill says that material connections between the speaker and the advertiser are "typically disclosable". Claude is then directed to look up the current rules on what form the disclosure takes and where it is placed. For influencer content, the research target is different: the current requirements on tagging, clarity and conspicuousness. Those requirements are to be checked for the particular channel and audience involved, so the research is tied to where the content appears and who sees it.